**`parse_output()` in the Claude Rust SDK**

`parse_output()` is a method on the response returned by `client.messages().create(params).await?`. It parses a structured output, meaning a reply from Claude that follows the JSON schema sent in the request. When that schema was raw JSON, the result can be read into a `serde_json::Value` by annotating the variable with that type, and the call is followed by the `?` operator.

```rust
use serde_json::Value;

let response = client.messages().create(params).await?;
let contact: Value = response.parse_output()?;
println!("{contact:#}");
```